When an agent in a self-hosted Claude Managed Agents deployment must stop, and Keycloak is the authorization server for its workload authorization grants, the cutoff may not be instant. A token that Keycloak issued earlier can remain usable for another 5 minutes, except where the MCP server introspects it each time. The deployment's operator names the users involved, and the Keycloak administrator's action is to disable every one of those users.